On May 7, 2026, Yikai Zhu and Ajay Arasanipalai of Descript spoke in San Francisco about evaluating agents. Their slot began at 11:30AM and ended at 12:00PM. The occasion was Anthropic's developer conference, Code w/ Claude 2026, and the title of the talk by the two Descript speakers was "Evals for subjective, stateful agents."